**Q: Bot joined as a regular participant. How does it ask for raw streaming rights mid-meeting, and how do I know it got them?**

Call `RequestRawLiveStream()` on the `IMeetingLiveStreamController`. The Windows Meeting SDK raw video capture guide in the Zoom plugin, part of Anthropic's knowledge-work-plugins repository, shows this runtime request for an app that is not the host. Its sample passes two wide-string arguments, a bot name and a description URL:

```cpp
IMeetingLiveStreamController* streamCtrl = meetingService->GetMeetingLiveStreamController();
streamCtrl->RequestRawLiveStream(L"My AI Bot", L"https://example.com/description");
```

To learn when permission has been granted, the app listens for the `onRawLiveStreamPrivilegeChanged` callback.